After trying Claude Sonnet 5.6 in a Claude app, a developer may wonder which instructions the model was working under during that chat. Anthropic makes them available at https://platform.claude.com/docs/en/release-notes/system-prompts/claude-sonnet-5-6, a page within the release notes. The text there applies to Claude Sonnet 5.6 as it runs on claude.ai and in the Claude apps. Instructions of this kind, which steer a model through a conversation, are called a system prompt, and this page publishes the one for Claude Sonnet 5.6.